# How Claude Code edits Jupyter notebooks

Claude Code has a built-in tool named NotebookEdit for changing Jupyter notebooks. It modifies one cell per call and finds that cell by its identifier, the `cell_id`.

Each call uses one of three edit modes, which decide what happens to the target cell:

| Mode | Effect |
| :- | :- |
| `replace` | Overwrites the source of the target cell. This mode is the default. |
| `insert` | Adds a new cell after the target. It requires `cell_type`, set to `code` or `markdown`. With no `cell_id`, the new cell goes at the start of the notebook. |
| `delete` | Removes the target cell. |

Replacing a code cell has a side effect in the saved file. The cell's execution count and its saved outputs are cleared, so the printed result or chart that sat under the old code is gone. You restore the output by re-running that cell, together with any cells that use the functions or variables it defines.

File encoding can block an edit. NotebookEdit refuses to change some files that aren't UTF-8, and a notebook encoded as Windows-1252 is one example.

Permission rules, which control when Claude may use a tool and when it asks first, cover NotebookEdit through the `Edit(...)` path format. A rule written as `Edit(notebooks/**)` therefore applies to NotebookEdit calls on files in the `notebooks` directory.